**I was asked to review a teammate's eval that compares prompts for our Claude API app. Some choices look odd to me. Should my write-up score how well they built it?**

No. Treat the write-up as a list of things worth a second look. The person who built the eval almost always knows something you don't: a constraint on the data, a deadline that forced a shortcut, or a trade-off they made on purpose. A choice that looks careless from outside may be fully justified by that context. An eval audit is a check of the cases, scaffolding, metrics and grader before anyone trusts the numbers, and its report exists to surface candidates for attention. Grading the author's work is not its purpose.